**In staging, `write` was allowed every time under `auto`. Safe to assume Claude Managed Agents will always let it through in production?**

No. The `auto` permission policy makes a decision for each call, not one decision for the tool. The server considers the specific input of the call and the session's content up to that moment. A `write` call with a different input, or one made later in a session with different content, can get a different outcome: it can run, be denied as high-risk, or pause for your `user.tool_confirmation`. Your staging runs show only how those particular calls were judged. Build the client to cope with all three outcomes. The fixed alternatives are `always_allow`, which executes the tool automatically, and `always_ask`, which waits for your approval.